**`gcloud auth application-default print-access-token` with Get Review Item**

`gcloud auth application-default print-access-token` supplies the credential in the Google Cloud (Anthropic managed) curl sample for Get Review Item, the beta Compliance API endpoint that retrieves a message flagged for review. The shell runs the command inside `$(...)` and inserts its output, a Google application-default access token, into the header:

```bash
-H "Authorization: Bearer $(gcloud auth application-default print-access-token)"
```

The header has the same `Authorization: Bearer` form as the direct Anthropic API sample, where the value is `$ANTHROPIC_API_KEY` instead.